Sending a message to a memory-backed Claude Managed Agents session requires its ID, so the ID is captured when the session is made. In the Code with Claude 2026 workshop "Agents that remember", adding `--format json` and piping to `jq -r .id` stores it in a shell variable. The creating command is `ant beta:sessions create`, which takes the agent ID, the environment ID, a title and `$MEM_RESOURCE`, the JSON object that describes the memory store:

```bash
SES_C=$(ant beta:sessions create --agent "$AGENT" --environment-id "$ENV" \
  --title "Attended — CMA talk (with memory)" \
  --resource "$MEM_RESOURCE" --format json | jq -r .id)
```

Messages then go out through `ant beta:sessions:events send --session-id "$SES_C" --event '{"type":"user.message",...}'`.